**Preventing silent image downscaling in the Claude Messages API**

Suppose you want to do your own resizing and never have the server shrink a too-large picture without telling you. The Messages API can refuse such a request instead, returning a 400 error that reports both the size of your image and the largest size that would fit the model's limit. Use those numbers to rescale and send again. To get this behavior in place of the default `"downsize"`, add the following to the image block:

```json
"transformations": {"oversized_image": "error"}
```